`autoModeEnabled` is the Claude Desktop managed configuration key that decides whether certain new Code sessions begin in Auto mode, one of Code's permission modes. In v20.24353.0 (2027-01-05), its reach grew: unless the key is `false`, new Code sessions on Claude Opus 4.6 and Claude Sonnet 4.6 started in Auto mode too. Only the value `false` prevents this start.